The Claude Code value and usage tabs are two additions to Claude Enterprise analytics. The value tab gives three estimates: productivity lift, cost per commit, and annual value. Anthropic describes these figures as estimates. Both tabs arrived as part of the analytics and cost controls announced for Enterprise admins, alongside usage and cost by group and user, plain-language questions, and spend alerts.